**After migrating from a cloud environment to self-hosted, will memory stores show up at a different path? I'd prefer `/workspace/memory` if I can set it.**

The path stays the same, and it isn't configurable. When a self-hosted `EnvironmentWorker` claims a Claude Managed Agents session that has memory stores attached, it downloads each store to the location a cloud session would use: a directory under `/mnt/memory/` derived from the store's name. A store called "User Preferences" lands in `/mnt/memory/user-preferences/`.

No field exists for overriding the mount path, so `/workspace/memory` isn't an option. You also don't have to tell the agent where to look, because the session's system prompt already describes the path to it.